Whether a cache diagnostics result from the Claude API names a part of the request to fix can be read from its suffix. A type ending in `_changed` pins the divergence on one request parameter and brings a `cache_missed_input_tokens` estimate with it: `model_changed` for `model`, `system_changed` for `system`, `tools_changed` for `tools` and `messages_changed` for `messages`. Two types lack that suffix, `previous_message_not_found` and `unavailable`, and they mean that no comparison was produced. Together these are the six values of `cache_miss_reason.type`.